The claude-tag-oncall plugin, Anthropic's set of oncall skills for Claude Tag (@Claude in Slack), shows trends as charts rather than prose throughout. The convention applies across the plugin instead of to one skill. Two of its outputs list a chart explicitly: the situation report posted by `incident-sitrep` during a live incident and the summary written by `incident-postmortem` afterward each include one.